**Q: Do I have to paste raw passwords into the Agent Proxy's secrets file? We keep ours in AWS Secrets Manager.**

You don't. The secrets file for Claude Code's self-hosted Agent Proxy is a YAML file on the proxy's machine, and each entry names two things: the hosts that the secret may go to, and where the proxy reads the secret. That location can be a file, an environment variable, AWS Secrets Manager, or Google Cloud Secret Manager, for example, so an entry can point at your existing store.

The proxy reads the secret itself. Watch the entry's `allowed_hosts` list: if it includes an Anthropic host, the secret can be sent to Anthropic.